Unfix Parameters (In Crisis Mode) is Strategy 1 of Problem Inversion Strategies, Skill 7 in the scientific-problem-selection skill of Anthropic's Bio-Research plugin. It is meant for run-of-the-mill issues in project execution, and its approach is to let a "sacred" fixed parameter float. The technique itself is covered in Skill 4 and is applied here in a crisis. For each fixed parameter, the researcher asks what would happen if it floated, what alternatives exist, and which alternative would be easier, faster or more informative.